Across a dozen Ruby scripts at a recipe website, Mei-Ling has been passing her Claude API key from method to method. She even wrote a small helper that reads the key from the environment and hands it to every client she creates. The key already sits in an environment variable named `ANTHROPIC_API_KEY`.

Her helper is unnecessary. In the Anthropic SDK for Ruby, the `api_key` argument of `Anthropic::Client.new` defaults to the `ANTHROPIC_API_KEY` environment variable, so the argument can be omitted. These two lines use the same key:

```ruby
anthropic = Anthropic::Client.new(api_key: ENV["ANTHROPIC_API_KEY"])
anthropic = Anthropic::Client.new
```

The default is tied to that exact variable name. Mei-Ling keeps `ANTHROPIC_API_KEY` set where her scripts run, deletes the helper, and uses the shorter form.